**Q: Can I wait for Security posture attestations to age out instead of clearing them by hand?**

Waiting won't remove them. Anthropic keeps both parts of an attestation from the Security posture page in claude.ai, the fields and the written comment, through each of these events:

* The attestation reaches its end date.
* The attestation ends automatically.
* Your organization's custom conversation retention period passes.

An attestation that has ended is therefore still a stored one. Storage lasts until someone clears the attestation or Anthropic deletes it along with your organization. One warning before clearing: an attestation made before data-handling settings blocked comments might carry a hidden comment, which clearing deletes, so contact your Anthropic account team first if you might need it.